`ANTHROPIC_API_KEY` is needed only for querying Claude in the Rust version of the Model Context Protocol (MCP) "Build an MCP client" tutorial. When the variable is unset or empty, the client still connects to the MCP server and lists its tools. It then prints `export ANTHROPIC_API_KEY=your-api-key-here` as a hint and exits instead of failing, matching the Python and TypeScript clients.

```rust
if std::env::var("ANTHROPIC_API_KEY").map_or(true, |key| key.is_empty()) {
    println!(
        "\nNo ANTHROPIC_API_KEY found. To query these tools with Claude, set your API key:"
    );
    println!("  export ANTHROPIC_API_KEY=your-api-key-here");
    return Ok(());
}
```